Three features at a scuba-training company share a config file of output limits, all chosen when the model did no reasoning: a course-handout writer (6,000 tokens), an email sorter, and a student help chat. The developer needs new numbers for Claude Sonnet 5.6.

Thinking can't be disabled on Claude Sonnet 5.6 and it consumes output tokens, so `max_tokens` in each Messages API request needs extra room. At `low` effort, the setting that minimizes thinking, add:

| Use case | Raise `max_tokens` by |
| --- | --- |
| Coding, agents and documents | About 16,000 |
| Classifiers | About 1,024 |
| Chat and support | About 1,024 |

The sorter and the chat each gain about 1,024, and the chat should be tested first because replies can start later. The handout writer lands near 22,000. That exceeds 21,333, above which the SDK requires streaming the response.